**`cfg.image_prune_min` and retained information**

`cfg.image_prune_min` is the number of screenshots that the computer-use-best-practices quickstart from Anthropic keeps after a rollover, the point where interval pruning drops the image count back down. Its README explains why the value matters. Summarization preserves more information than pruning, because a summary keeps a textual account of what happened while pruning deletes old screenshots outright. The README advises keeping the field high enough that the model still has the visual context it needs after a rollover. The default is:

```
image_prune_min=3
```